Which workspace ID should accompany a Claude API call is something the request has to state when its key is scoped to the organization. This applies to personal keys and to service account keys with that scope. The Anthropic Rust SDK (beta) lets a developer make the choice per request, and the value travels in the request header named `anthropic-workspace-id`.